Diego buys media for a travel company, and his director has asked him to test advertising inside an AI chat assistant, with a firm ceiling on spending and a way to count bookings.

For ChatGPT Ads, also called OpenAI Ads, the OG Ads Manager plugin in the Claude marketplace includes a component named `chatgpt-ads`, which works with Opus Growth. Its listing names connecting an ad account, campaigns, ad groups, context hints, bids, chat card ads, spend limits, conversion pixels and events, and insights.

Diego's test maps onto those items. He connects the ad account, sets up a campaign with ad groups, bids and chat card ads, applies spend limits for the ceiling, and uses conversion pixels and events for counting. The listing says connection links and data reads run without a preview, whereas every change to the ad account is previewed and applies only after he confirms.